Anthropic Academy offers four resources that Anthropic lists for students, educators and administrators in higher education. Their titles are "AI Fluency for students", "AI Fluency for educators", "Teaching AI Fluency", and "AI Fluency: Framework & Foundations". Anthropic presents them on its higher education page as material for integrating AI thoughtfully into an educational environment.